Completion counts on a car-rental company's leaderboard keep creeping up: the Go service inserts a fresh row whenever a course record arrives, so one employee's course appears twice after an update.

The service reads Claude Academy enrollments from the Admin API, where an enrollment is one member's record in one of Anthropic's courses on using Claude. An enrollment keeps its `id` when it changes, so a record from a later run can be matched with the one stored earlier. The value looks like `acen_01HXYZABCDEFGH`, and it is `ID` in Go and C#, and `id()` in Java.

The fix is to make `ID` the table's unique key and overwrite the existing row on a match. This also absorbs unchanged enrollments, which filtering by `updated_at` can return. The endpoint requires Claude Enterprise without HIPAA readiness enabled and a `read:academy` key.